An internal-tools developer at a retailer wants a change log entry each time his script edits Claude Tag settings: which Slack channel, in which workspace, and when. He had planned a separate lookup table for the Slack identifiers.

The response already carries them. A successful call to the Claude API's beta Update Slack Channel endpoint, `POST /v1/organizations/claude_tag/slack_channels/{id}`, returns status 200. The example response has the top-level fields `id`, `created_at`, `updated_at`, `type`, `settings`, `sources` and `slack`. With `settings` and `sources` omitted, it reads:

```json
{
  "id": "id",
  "created_at": "2019-12-27T18:11:19.117Z",
  "slack": {
    "channel_id": "C0456EFGH",
    "workspace_id": "T0123ABCD"
  },
  "type": "slack_channel",
  "updated_at": "2019-12-27T18:11:19.117Z"
}
```

His log can take the channel from `slack.channel_id`, the workspace from `slack.workspace_id` and a timestamp from `updated_at`. The `type` field holds `"slack_channel"`.